"Create workspace" is the Claude Console button for adding a workspace, and it is clicked twice. Go to the Workspaces page, click "Create workspace," enter a name such as "Eligible customers," and click "Create workspace" again to finish. A platform separating traffic to offer zero data retention on Covered Models (Legacy ZDR) repeats this for each group. A new workspace doesn't copy settings from other workspaces, so check its data residency and its spend and rate limits before sending traffic.